`"cache_control": {"type": "ephemeral"}` sets a prompt caching breakpoint, and the Claude Messages API accepts it on a `compaction` block. That block holds the summary that threshold compaction (beta header `compact-2026-01-12`) writes once input tokens reach a trigger. With the breakpoint on the block, inside its `assistant` message, the summarized content is cached.

```json
{
  "role": "assistant",
  "content": [
    {
      "type": "compaction",
      "content": "[summary text]",
      "cache_control": { "type": "ephemeral" }
    },
    { "type": "text", "text": "Based on our conversation..." }
  ]
}
```